**Can I count on the changelog that ships inside the Zoom macOS Meeting SDK package as my record of what changed between versions?**

Not on its own. The Zoom plugin for Claude, a partner-built plugin in Anthropic's knowledge-work-plugins GitHub repository, addresses this in its versioning and compatibility reference for the macOS Meeting SDK. It notes that the changelog in the package is based on external links, and it advises developers to "maintain local upgrade notes for exact behavior changes." Local upgrade notes are a record that your own team keeps. Each time you move to a different SDK package, write down exactly which behaviors changed, so that the details are held with your project and you are not depending only on the links in the packaged changelog.